Coloring cells by a rule you describe in words, such as "red if over budget," is done in Claude Sheets through "Conditional formatting" (toolbar or right-click menu) followed by "Write rules." Charts follow a similar pattern: select your data, choose "Insert chart," describe it, and select "Make this chart." These described requests use Claude and count toward usage limits. To choose the chart type yourself, select numeric cells and use "Insert chart" or right-click "Make chart." Claude Sheets, built into Claude, is in beta on Pro, Max, Ultra, Team, and Enterprise plans.